Plan mode in the desktop app's Code tab and in VS Code changed in Claude Code 2.1.332 (November 25, 2026). When no auto mode safety check can judge a command, plan mode asks the user for approval instead of refusing the command. The change applied to plans entered from the Manual or Accept edits modes.